Out of the box, Claude Tag is off in every Slack channel that has a Slack guest in it. An admin can change that for the whole **Slack** page, one workspace, or one channel: open the page under **Claude's access > Channels**, choose **Advanced**, and look in the **Access** group. The control there, which also governs answers in Slack Connect channels shared with another company, is **How should Claude work in channels with guests**.